Claude Tag's GitLab connector, which lets Claude call the GitLab API with a personal access token, can be limited to certain channels, so it helps to confirm from inside a channel that GitLab is available there. Asking Claude directly settles it: when GitLab applies to that channel, Claude's answer names GitLab. The question to post is:

```
@Claude what can you access from this channel?
```